**In my `betaZodTool` call I wrote `schema` and `handler` from memory, and I doubt those are the right keys. What should the object look like?**

The keys you want are `inputSchema` and `run`. In the Anthropic TypeScript SDK, a tool definition made with the beta helper `betaZodTool` uses four fields: `name` identifies the tool, `inputSchema` holds the Zod schema of its input, `description` says what it does, and `run` is the function that receives the input and returns the result.

```typescript
import { betaZodTool } from "@anthropic-ai/sdk/helpers/beta/zod";
import { z } from "zod";

const weatherTool = betaZodTool({
  name: "get_weather",
  inputSchema: z.object({ location: z.string() }),
  description: "Get the current weather in a given location",
  run: (input) => `The weather in ${input.location} is foggy and 60°F`
});
```

The `location` property declared in the schema is what `run` reads as `input.location`.